**Idle timeout in Claude Code**

The idle timeout is Claude Code's built-in time limit for MCP tools. Claude Code ends a tool call that goes this long without sending either a result or a progress update, which is a short message about how far along the tool is. The default is five minutes for a server reached at a URL over HTTP and 30 minutes for a server on your own computer over stdio. Claude then receives an error message in place of a result.